**Q: We use EFS for ourselves today, have no Anthropic account team, and want to extend it to customers from the same organization. Who signs off?**

Contact the Anthropic sales team at claude.com/contact-sales. When an organization has Enterprise Frontier Safeguards (EFS) only for its own use, or had it that way in the past, Anthropic must confirm that you can offer EFS to customers before you continue the Claude Platform setup. Companies with an account team get that confirmation from the account team, and companies without one go to sales.

Also revisit the "same organization" part of the plan. Offering EFS requires customers' traffic in one organization and your internal use of Claude in a different one.